**A proxy variable that settings files can't set on host-managed networks**

When Claude Code runs somewhere the host manages the network, one proxy-related variable belongs in the process environment and not in a settings file. That variable is `CLAUDE_CODE_PROXY_RESOLVES_HOSTS`. The release of November 6, 2026, version 2.1.319, stopped settings files from setting it under that condition, so a value kept in a settings file needs to move to the environment of the process.